Meeting content and files that Claude moves from a linked computer may reach Claude with no verdict from an organization's AI security server. So may files from email, Discord, Microsoft Teams or Slack. On the product side, the gap includes Claude in Chrome, Claude Tag, the Files API and cloud sessions, even a cloud session that began as a chat. All of these are either unchecked or not always checked by file checks, the Inference hooks beta that screens claude.ai uploads for Claude Enterprise organizations.